**Which Claude models hang on to their reasoning from previous turns without me asking?**

The Claude API keeps thinking blocks from previous assistant turns by default on these models:

* Claude Opus 4.5 and later Opus models
* Claude Sonnet 4.6 and later Sonnet models
* Claude Haiku 5.5
* Claude Fable 5.2, Claude Fable 5.1, and Claude Fable 5
* Claude Mythos 5.2, Claude Mythos 5.1, Claude Mythos 5, and Claude Mythos Preview

Thinking blocks hold the thinking Claude generated in a turn's output. On the models listed, the kept blocks count toward the context window like any other input tokens, so include them when you estimate how quickly a multi-turn conversation fills it. Thinking block clearing can override this default.